Several regulars in the Model Context Protocol (MCP) Discord have noticed that one of the people who enforces the rules breaks them himself. Lucía, who runs a small development shop and reads the channels daily, wants to know whether anyone can take that position away. A second enforcer she knows is worn out and wonders whether she may simply quit.

Both cases concern the Community Moderator role in SEP-2148, the MCP Contributor Ladder (created 2026-01-15, status Final). Core Maintainers may remove a Community Moderator on two grounds: failure to uphold moderation standards, or Code of Conduct violations. In the first case, removal is therefore a decision for Core Maintainers. The tired moderator can leave, because moderators may step down voluntarily at any time. SEP-2148 is preserved as a historical record of the design as accepted.